Flour and butter prices for a bakery chain come from a lookup function that the developer's own server runs on the agent's behalf. A buyer interrupts a large recipe-costing job, and several lookups are left outstanding. They were already allowed, so there is nothing to deny, and running them would fetch prices nobody needs.

In Claude Managed Agents (beta), that function is a custom tool, and the callers are threads of a dynamic workflow run, a job the agent splits into phases. After a `user.interrupt`, such calls might still wait on the client, which has to answer each one. To cancel an allowed custom tool call, send its result with `is_error` set to `true` and a text in `content` that says why, for instance:

```text
Cancelled: the buyer interrupted the costing job, so this price lookup was not run.
```